**Why a Claude Code compaction computed a fresh summary**

When Claude Code computes a new summary during compaction instead of reusing one prepared in the background, its telemetry states the reason with one of three values: `"miss_custom_instructions"`, `"miss_hook"`, or `"miss_not_ready"`. A reused background summary is recorded as `"hit"`. Expect these values only on compactions with a `"manual"` trigger, or on idle compactions with an `"auto"` trigger in an interactive terminal session. They are found in the `precompute_reuse` attribute of the `claude_code.compaction` OpenTelemetry event.